**So BlackLine's AI agents just take over the workflows and the finance team steps out?**

That isn't how BlackLine presents it. Its Claude Marketplace listing says the platform orchestrates financial workflows by coordinating AI agents, people and processes across complex financial operations. People are one of the three things being coordinated. The listing frames the goal as cutting manual effort "while keeping finance teams in control." BlackLine, which is powered by Verity AI and Claude, also describes human-in-the-loop processes, meaning processes in which people stay involved, as part of how AI-driven activity is governed.